A gateway that serves Claude for Microsoft 365 under Enterprise Admin Console management has two requirements. First, it accepts members' tokens in the `Authorization: Bearer` form. Second, it allows CORS (cross-origin requests) from `https://pivot.claude.ai`, and the allowed headers include `authorization`. An admin confirms both before turning on sign-in from the add-in for Excel, PowerPoint, Word, and Outlook.